`OTEL_LOG_USER_PROMPTS=1` is the setting required to capture actual prompt content in Claude Code's `claude_code.user_prompt` OpenTelemetry log events, according to the Claude Code ROI guide in Anthropic's claude-code-monitoring-guide repository. The guide's example pseudocode query pulls the account ID, prompt, prompt length and timestamp for the last 30 days.

```
userPromptEvents = query {
  from: claude_code.user_prompt
  select: [user.account_uuid, prompt, prompt_length, event.timestamp]
  where: event.timestamp >= now() - 30d
}
```